**Q: What replaces `computer_20251124` for computer use on Claude Fable 5.2 via the Claude API? Can I just swap the type string?**

The replacement is the `computer_toolset_20260801` toolset, and it takes more than a string swap. On Claude Fable 5.2, a `tools` entry of type `computer_20251124` returns a 400 error on every platform except Amazon Bedrock. Make these changes:

1. Declare `computer_toolset_20260801` in `tools`.
2. Send that entry with no `name` and no display dimensions.
3. Drop the computer use beta header.
4. Update your agent loop to work with the toolset.

The entry in the request's JSON `tools` array becomes:

```json
{"type": "computer_toolset_20260801"}
```